**The Data Export Ticket in the Claude Cookbook Routing Example**

The Claude Cookbook notebook "Basic workflows," published December 19, 2024, demonstrates routing, a pattern in which one LLM call picks a specialized prompt for an input and a second call answers with it. Its Python example handles customer support tickets. In the third test ticket, subject "How to export data?", a customer named Mike asked how to bulk export all his project data to Excel. Choosing among billing, technical, account and product, the notebook's recorded run sent this ticket to the "technical" team. The notebook is sample code for teaching the concept and is not production code.